An administrator of self-hosted Claude Managed Agents can clear a risk detection flag so that the session stays out of emails and no longer contributes to pausing the agent automatically. The effect reaches every member of the workspace, and there's no way to reverse it, although a subsequent review can put a flag on the same session again. The action that does this is **Dismiss session**.